Rapid processing went to Claude 3 Haiku and more complex analysis went to Claude 3.5 Sonnet in the AI architecture that Thomson Reuters developed for its diverse professional users. For efficiency, the company relied on Claude features that included prompt caching. This split of models across the Thomson Reuters product suite is described in Anthropic's case study on the company's use of Claude in Amazon Bedrock.